Whenever the developer of a stargazing planner on the Claude API asks a subagent for an improvement, it hands back a patch, even for a quirk that appears in one case. The patched runs then score about the same as before.

The subagent lacks a number to compare against. In eval hill-climbing, the analyzer subagent that reads train-split transcripts is told roughly how far the target metric moves by chance, and it is told to decline when a fix cannot beat that:

```
The noise floor on `<metric>` is about `<±X>`: if a full fix would still land inside it, say so instead of proposing a change
```

The analyzer also states what the failing behavior costs across train cases, which caps the gain. With a floor of ±4 points and a quirk costing 2, it reports that the fix would be unmeasurable and produces no diff.